**I've got a backup of the deployment, so why would a rollback of self-hosted Claude Managed Agents need a separate copy of our `wag` credentials?**

Because a restore can remove a `wag` credential, the vault credential used by workload authorization grants (beta). On a release with grants you have to replace any that are missing or changed, and a saved record shows you what each one looked like.

Before rolling back the upgrade, save the API's record of each active `wag` credential. Make those requests as a caller that can read every vault, such as an `admin`. For the full procedure, use the documentation in the archive of the release that you're leaving, not the one that you're returning to.